CMA_remember_user_preferences, CMA_coordinate_specialist_team and CMA_verify_with_outcome_grader are three guided tutorials for Claude Managed Agents (CMA). CMA_remember_user_preferences teaches memory stores across sessions, applied to learning and recalling customer preferences. CMA_coordinate_specialist_team builds a multiagent coordinator with three scoped specialists. CMA_verify_with_outcome_grader teaches Outcomes, the grade-and-revise loop, which the launch-your-agent skill treats as its default kickoff pattern.